**Silent failure in the build-connector skill**

The build-connector skill, part of Anthropic's Small Business plugin in the knowledge-work-plugins GitHub repository, lists silent failure among its gotchas, the failure modes it wants Claude to avoid when connecting an owner's tools. The bad pattern it names is returning an empty result when a fetch fails. Its reasoning is that a connector which stops working without saying so produces confidently wrong output. In the skill's illustration, the morning brief shows no open work orders and the business owner believes it.